The operations developer at a bike-rental service lets the SDK execute the agent's dock-status tool. He wants a log line whenever one of those calls fails, and a way to shut the executor down once the conversation turn ends.

The session tool runner in the Claude Managed Agents TypeScript SDK covers both. It is an async iterable of tool calls, so `for await` yields each call, with `call.name` and `call.isError` available for logging. Calling `runner.abort()` stops it.

```typescript
const runner = client.beta.sessions.events.toolRunner(session.id, { tools: [dockStatus], maxIdleMs: 0 });

async function runTools() {
  for await (const call of runner) if (call.isError) console.error(`${call.name} failed`);
}
```

In this code `dockStatus` is a `betaZodTool` definition, and `maxIdleMs: 0` means no idle timeout. His own event loop runs alongside `runTools()`, and he calls `runner.abort()` when that loop finishes.